A solo founder changes models in Claude Code several times a day and wants a line in a personal log each time a session moves to an Opus model. Changes to other models don't interest him.

Claude Code's model-switch hooks cover this. A hook is a shell command run automatically at a lifecycle event, and its `matcher` field limits when it fires. For `PreModelSwitch` and `PostModelSwitch`, the matcher filters on the canonical name of the model the session switches to. He can name one model (`claude-opus-5`), list alternatives (`claude-opus-4-6|claude-opus-5`), or use a regular expression (`.*opus.*`). The pattern suits his goal, so his settings file gets:

```json
{
  "hooks": {
    "PostModelSwitch": [
      {
        "matcher": ".*opus.*",
        "hooks": [
          { "type": "command", "command": "date >> ~/opus-switches.txt" }
        ]
      }
    ]
  }
}
```